**Sending messages before a Python MCP tool returns**

For a progress update to be useful, it has to go out in the middle of the job, before the tool's function has returned. Each such update is a brief report of work done so far, and it restarts Claude Code's wait for the tool. In the MCP Python SDK, the way the function is declared is what makes mid-run updates possible:

```python
from mcp.server.mcpserver import Context

@mcp.tool()
async def install_on_tablets(version: str, ctx: Context) -> str:
    for tablet in range(1, 13):
        await install(version, tablet)
        await ctx.report_progress(tablet)  # sent while the function is running
    return "All 12 tablets have the new version."
```

The declaration begins with `async def` instead of plain `def`.